Out of habit, Emeka typed an @ sign and the name of his database's MCP server into Claude Code, expecting to switch that server on as he once had. It no longer worked that way, and the data journalist had a deadline approaching.

Claude Code 2.1.6 removed the ability to @-mention MCP servers to enable or disable them. The replacement given with that release was a slash command:

```
/mcp enable <name>
```

Here `<name>` stands for the name of the MCP server. To turn his database server on, Emeka needed to run `/mcp enable` followed by that server's name. Any personal notes or team instructions that described toggling an MCP server through an @-mention were out of date as of Claude Code 2.1.6.